Permission policies govern one decision in Claude Managed Agents (beta): whether a call that the model makes to a tool runs. On a self-hosted worker, that scope has a limit. A policy doesn't stop code on the worker's host from reaching a custom tool's code or credentials directly, and `bash` commands that the agent runs count as such code. Anthropic cannot enforce the policy against anything that takes this direct route on your host.